Kwame, a computer science student, keeps pasting the same review request into Claude Code and wants to save it as a reusable slash command. He has never written YAML and asks how little the file can contain.

It can contain just the prompt. Frontmatter, the YAML metadata at the start of a command file, is optional, and the plugin-dev plugin's frontmatter reference shows a minimal command without any:

```markdown
Review this code for common issues and suggest improvements.
```

The next step up, which the reference calls a simple command, adds only a `description` field between two `---` lines:

```markdown
---
description: Review code for issues
---

Review this code for common issues and suggest improvements.
```

The description says what the command does and is shown in `/help` output. Without it, the default description is the first line of the command prompt, so Kwame's bare version works too.